`Marketplace has no plugins defined` and `No marketplace description provided` are warnings, not errors, that `claude plugin validate` can print for a Claude Code plugin marketplace. The first says that `plugins` contains no entry, and adding at least one clears it. The second says the marketplace file lacks a top-level `description`, and adding that field clears it.